**Q: Curious about what happens when a subagent hangs in my TypeScript Agent SDK app. Does the parent ever find out, and do I lose whatever a background subagent had already produced?**

The parent is told. Claude Code runs a stall watchdog for subagents, configured with the `CLAUDE_ASYNC_AGENT_STALL_TIMEOUT_MS` environment variable. Its timer resets on each stream event, so it measures the time since the last event and not the subagent's total running time.

When a stall occurs, Claude Code aborts the subagent and reports the stall to the parent. For a background subagent it takes two more steps: it marks the task failed, and it attaches any partial result, so that output is still available. You set the variable, in milliseconds and as a string, through the `env` option of `query()`.